**Q: If I filter the Claude Enterprise cost report to `claude_meetings`, I get everything Claude Meetings costs us, right?**

No. In `GET /v1/organizations/analytics/cost_report`, the product value `claude_meetings` covers work that Claude Meetings runs for the organization rather than for a user account. Two kinds of Claude Meetings cost fall outside it. First, some of that organization-level work is reported under `claude_code`, including work from before your organization's reports began to show `claude_meetings`. Second, other Claude Meetings usage, such as Claude using a member's connectors in a meeting, is reported as that member's own usage.

The report is a legacy endpoint that requires a Claude Enterprise plan and an API key with the `read:analytics` scope. For new integrations, use `GET /v1/organizations/analytics/cost`.